# Worked example: one number from a 5,000-row CSV on the Claude API

An insurance agent built on the Claude API must answer: "What was the total paid_usd on collision claims with a 2024 loss_date?" The data sits in a 5,000-row ledger, and only one aggregate figure is wanted.

Instead of pasting the ledger into the prompt, upload it through the Files API and mount it into the code execution tool, a sandbox where Claude can run pandas. Only the answer returns to the context window. The Anthropic Python SDK code below follows the Claude Cookbook's cost optimization guide of August 9, 2026, where `MODEL` was Opus by default.

```python
from pathlib import Path
import anthropic

client = anthropic.Anthropic()
LEDGER = Path("assets/claims_ledger.csv")
QUESTION = "What was the total paid_usd on collision claims with a 2024 loss_date?"

uploaded = client.beta.files.upload(
    file=(LEDGER.name, LEDGER.read_bytes(), "text/csv"),
)
r = client.messages.create(
    model=MODEL,
    max_tokens=2048,
    extra_headers={"anthropic-beta": "files-api-2025-04-14"},
    tools=[{"type": "code_execution_20260120", "name": "code_execution"}],
    messages=[{"role": "user", "content": [
        {"type": "container_upload", "file_id": uploaded.id},
        {"type": "text", "text": (
            f"{QUESTION} Write a single pandas snippet that reads the mounted CSV, "
            "filters, and prints only the numeric total. Do not preview, describe, "
            "or print any rows or columns of the data itself."
        )},
    ]}],
)
```

The upload goes through the SDK's beta namespace, and its `id` is what the `container_upload` block references. The prompt asks for a single snippet that prints the total and nothing from the table.

| Approach | Input tokens | Output tokens | Cost |
|---|---|---|---|
| CSV pasted in context | 135,201 | 256 | $0.6824 |
| Files API plus code execution | 19,764 | 1,790 | $0.1436 |

The guide reported the second approach as 79% cheaper. That figure covers tokens alone and leaves out sandbox container time.